A team whose application depended on PDF support, tool use, and the Files API could find all three through Azure as of November 18, 2025. Agent Skills and extended thinking were accessible there too, and prompt caching came in the 1-hour version as well as the 5-minute one. All of these were part of the full Messages API access that launched that day with Claude in Microsoft Foundry, Anthropic's offering for Azure customers.